Developers at Kwame's consultancy each configure Claude Desktop for different client projects. He wants to control only when the app updates and which proxy it uses, and he fears that any pushed profile will lock everyone's settings.

A managed source, such as an MDM profile or registry policy, that sets only app-behavior keys does what he needs. These keys cover things like an update policy, a restart window or a network proxy; `disableAutoUpdates` and `egressProxyUrl` are examples. The in-app configuration window stays editable, and values from the local configuration, a bootstrap server or the Enterprise Admin Console still apply.

There are limits. Claude Desktop takes some keys from the profile alone, ignoring other sources for them. The profile also still changes some device behaviors: for example, WSL sessions are refused unless Windows machine policy (`HKLM`) sets `disableWslSessions` to `false`.